A project that "would have never made a priority list" is how Chad Bockert, SVP of the AI Transformation Office at World Wide Technology (WWT), characterized one tool that gives sellers a different way to show up with their customers. He regarded it as being about growth more than efficiency. The tool is a new pre-sales application, most of which business users built with Claude. When Anthropic published its case study, the application was in security review ahead of reaching WWT sellers company-wide.